# Worked Example: A Reporting Skill for a Team

Suppose a team wants Claude to follow its own procedure when producing reports from spreadsheets. Agent Skills, Anthropic's folders of instructions, scripts, and resources that Claude loads when needed, fit this job. A customer quoted in Anthropic's Skills announcement described similar work in management accounting and finance, saying that Claude "processes multiple spreadsheets, catches critical anomalies, and generates reports using our procedures," and that a day's work now takes an hour.

**Creating the skill.** One team member uses the "skill-creator" skill, which guides the process interactively. Claude asks about the reporting workflow, builds the folder structure, formats the SKILL.md file, and bundles the required resources, with no manual file editing.

**Installing it in Claude Code.** The team member adds the skill manually to this directory:

```
~/.claude/skills
```

Claude Code can also install skills via plugins from the `anthropics/skills` marketplace.

**Sharing it.** Colleagues receive the skill through version control. If the team later builds a custom agent, the Claude Agent SDK offers the same Agent Skills support.

**Using it.** During a task, Claude scans the available skills for a match. A reporting request is relevant to the new skill, so Claude loads it automatically, taking only the minimal information and files needed in order to stay fast. On an unrelated task, Claude does not access it.

**A precaution.** Skills give Claude access to execute code. Before adding skills from elsewhere, the team follows Anthropic's advice to be mindful about which skills it uses and to stick to trusted sources to keep data safe.